Claude Sonnet 5.5 thinking blocks came with an account restriction, announced on September 28, 2026. A block worked only in the account that produced it or in an account linked to that one. If any other account sent the block, the Claude API dropped it before the model saw it, and the request succeeded anyway. The restriction did not affect thinking blocks from earlier models.